A first rendering of a poster or artwork is not meant to be the finished result when Claude follows Anthropic's instructions for static visual art. After the canvas exists, Claude is told to return to the code behind it for a second round of refinement and polish, aiming at "a philosophically designed masterpiece." That instruction sits under the heading "FINAL STEP" in canvas-design, a skill kept at skills/canvas-design/SKILL.md in the anthropics/skills repository on GitHub.